**How do the shutdown commands for a self-hosted Claude Managed Agents upgrade pick out the right Kubernetes resources without hardcoded pod names?**

They select on the label `anthropic.com/role`. The commands use three values: `server`, `dispatcher` (the component that manages sandboxes), and `sandbox`. For instance, this stores the name of the server's Deployment in a variable:

```bash
server=$(kubectl -n cma-server get deployment -l anthropic.com/role=server -o jsonpath='{.items[*].metadata.name}')
echo "$server"
```

Empty output means you should check that `kubectl` points to the right cluster. The same label drives the later steps, such as ending the sandbox pods:

```bash
kubectl -n cma delete pod -l anthropic.com/role=sandbox
```

Run that delete only after the dispatcher has stopped, with your server still running.